**Weighing a surprising search result without opting into a beta**

A research agent on the Claude API may need to reconsider its plan when a tool returns something unexpected. Deprecated extended thinking would need a beta to think at that stage. `"disabled"` thinks nowhere, and `"between_tools"` supplies progress updates containing text rather than reasoning. The type that fits is adaptive thinking: on any model that has it, thinking follows a tool result when that result calls for it.